Getting an isolated Claude Code session in a directory that isn't a git checkout depends on what that directory is. An unversioned folder needs a repository and one commit first, so run `git init`, make the first commit, and pass `--worktree` again. A working copy from another version control system, such as Mercurial or Perforce, needs the hook named in the message to be set up. Dropping the `--worktree` flag lets Claude work right in the directory instead. All three choices address the error `Can only use --worktree in a git repository`.